Emergent, a platform whose autonomous coding agents are powered by Claude, shortens the time needed to build software, according to Anthropic's case study of the company. The study states that projects that would traditionally take a freelancer two weeks get built in two hours on Emergent. Its agents write code, manage databases, handle deployment and debug issues in cloud-based development environments.